After adding a Google Cloud KMS key on Claude Platform, an admin checks it before the irreversible step of attaching it to a workspace as a customer-managed encryption key (CMEK). The Claude Console reports the outcome as **Connected** when the check passes and as **Connection failed** when it doesn't. To start the check, find the key in the **Encryption keys** list on the Data retention page and click **Verify** beside it.